Whether a gated email tool was refused or simply failed to send, its Go handler reports it in the same shape: no content and a non-nil error. A delivered email flips both halves, returning text and `nil`.

```go
if err := sendEmail(input.To); err != nil {
    return anthropic.BetaToolResultBlockParamContentUnion{}, err
}
return anthropic.BetaToolResultBlockParamContentUnion{
    OfText: &anthropic.BetaTextBlockParam{Text: "sent to " + input.To},
}, nil
```

In this snippet `sendEmail` is application code. The content half of the pair, for handlers run by the Claude API Go SDK's beta `BetaToolRunner`, is always typed `anthropic.BetaToolResultBlockParamContentUnion`.